Oskar, a hobbyist learning to script, opens a terminal that starts in his Windows home folder and launches a sandboxed command with the current folder writable. The session is refused, although he only asked for write access.

With a profile read grant recorded, Anthropic Sandbox Runtime (srt), in alpha on Windows, checks every path a session would grant against the grant's excluded paths. The check covers `filesystem.allowRead` and write roots alike, meaning `allowWrite` and so the working directory. A write root grants read too, and its grant is kept between sessions.

As a result, a session cannot use the profile directory, `AppData`, or another directory that contains an excluded path as its working directory. Oskar should pick a narrower one, such as the project's own directory, and start the session from there.